# Vocabulary for turns that mix server and client tools (Claude API)

**Server tool.** A tool that the Claude API executes itself, such as web fetch. You declare it in the `tools` array with a versioned `type` and a `name`:

```json
{"type": "web_fetch_20250910", "name": "web_fetch", "max_uses": 5}
```

**Client tool.** A tool that your own code executes. A user-defined one, such as `run_command`, is declared with three fields: `name`, `description` and `input_schema`. A single `tools` array can hold server tools and client tools together.

**Mixed turn.** A response in which Claude calls both kinds in one group of parallel calls. It contains a `server_tool_use` block and a client `tool_use` block, and its `stop_reason` is `"tool_use"`.

**Deferred call.** A server tool call, made directly by Claude in a mixed turn, that has not run yet. A deferred `web_fetch` waits until you send back the client `tool_result` blocks. The next response then opens with its `web_fetch_tool_result`, continues with Claude's newly generated content, and carries a fresh `stop_reason`, for example `end_turn`. Programmatic tool calling is a different case: there the client call comes from code that is already running in `code_execution`, and your results resume that code.

**`tool_use_id`.** The field on a result block that names the call it answers. It is how a `server_tool_use` block and its result pair up, and position is not. In a mixed turn the call sits in the first response, the result sits in a later one, and the call is not repeated there.

**Paused turn.** A response with `stop_reason: "pause_turn"`, returned when the API pauses its server-side loop on a long-running turn. It may end with an unrun `server_tool_use` block, but no client `tool_use` block is ever left waiting in it. A response that stops for your tools reports `tool_use`, never `pause_turn`.